**Letting other mods and Claude Code handle an event**

A Claude Code mod often wants to react to an event without taking it over, so the remaining mods still see it and Claude Code still does what it normally does. The event travels in that order: other mods, then the built-in behavior, with the result coming back to the caller. The function that does this is the next handler, `next`, which every hook (event handler) receives in Claude Code v2.1.287 or later. Here the event input `e` is forwarded so the session starts normally:

```javascript
on('session.start', async ($, e, next) => {
  return next(e)
})
```